**Q: Are companies actually using AI agents for anything longer than a one-off task?**

Most are, according to Anthropic's 2026 State of AI Agents Report. In its chapter "The current landscape," which covers how organizations deploy AI agents, the report found that more than half of organizations (57%) used agents for multi-step workflows. Only 10% used agents that perform single-step tasks alone. The report describes this as work that goes well beyond chat interfaces and single-step automation. The single-step share was small at every company size: 5% at startups and small and mid-sized businesses (SMBs), 11% at mid-market companies and 9% at enterprises.